A platform administrator runs mixed traffic against the company's MCP server and sees overall latency climb. She needs to know whether the search tool, the document reads or the prompts are responsible.

The summary of an MCP Inspector `--load-scenario` run, which executes a weighted mix of `tools/call`, `resources/read` and `prompts/get` steps, answers at two levels. The totals stay at the top level and cover the whole mix. A `steps` array adds one entry per step, with its `name`, `method`, `target` and `weight`, followed by the same counts, rates, latencies and messages as the totals, for that step alone.

```bash
mcp-inspector --cli <server> --method tools/call \
  --load --load-scenario scenario.json --load-duration 30 --format json
```

She can compare the entries in `steps` to find the slow one. Thresholds, such as `--load-max-p99`, judge the whole mix through the top-level totals.